Beta is the status of Claude Managed Agents for web domain restrictions on every platform that lists it: the Claude API, Claude Platform on AWS, and Claude Models on Google Cloud (Anthropic managed). The feature sets `allowed_domains` or `blocked_domains` on the agent toolset's `web_search` and `web_fetch` entries. Its required beta header is `managed-agents-2026-04-01`, and all models are supported.